**Audit logs versus the Compliance API for Claude for Word**

*Enterprise admin here. I can't find any Claude for Word activity in our audit logs. We have the Compliance API on; isn't that the same thing?*

They are two separate features, and Claude for Word is covered by only one of them. Activity in the Word add-in is not included in Enterprise audit logs, so its absence there is expected. For Enterprise organizations that have the Compliance API enabled, however, Claude for Word sessions are included in the Compliance API. No additional setup is needed for this coverage, and the same Compliance Access Keys apply, so the keys you already use work for these sessions too.